**We set a version ceiling for Claude Code. Will auto-update jump past it and lock people out?**

On native and npm installs of Claude Code, no. When managed settings contain `requiredMaximumVersion`, the key that names the newest version your organization lets start, both background auto-updates and `claude update` skip any release above it. With a ceiling of `"2.1.345"`, for example, those two update paths pass over higher versions on such installs.

That skipping applies to native and npm installs. The Claude desktop app is a case to watch separately: when it updates, its own copy of Claude Code can end up newer than the ceiling, and local sessions in the Code tab then don't start. The setting requires Claude Code v2.1.163 or later.